Porting a Claude Enterprise plugin inventory script from Python to another language changes two spellings. Python's `client.organization` becomes `client.Organization` in Go or C#, `client.organization()` in Java or Rust, and `$client->organization` in PHP, while a shell version calls `ant organization`. The page-size option `limit` becomes `Limit` in Go and C# and `.limit()` in Java and Rust. In each form, when the tool retrieves more pages itself, this Python loop and its equivalents continue past the page size through all Plugins API results:

```python
for plugin in client.organization.plugins.list(owner_type="organization", limit=20):
    print(f"{plugin.id}: {plugin.name}")
```